**I'm new to privacy work. Product keeps telling me a new feature is fine because we've been doing something a lot like it for years. How does Anthropic's triage skill treat that argument?**

It rejects the argument as a substitute for triage. The use-case-triage skill in the privacy-legal plugin, from Anthropic's claude-for-legal repository, decides whether a processing activity needs a Privacy Impact Assessment. According to the skill, "we already do something similar" isn't a triage, because existing processing that was never assessed does not grandfather new processing. The test it gives Claude looks at three dimensions: scale, purpose and data category. When the new activity differs materially from the old one in any of these, Claude is told to triage it fresh.